A business school student is writing about companies that changed direction when generative AI arrived, and he needs an example with a named leader and a date. Section fits. According to Anthropic's case study, Section was founded as a leadership training provider building "the business school of the future." In early 2023 it pivoted to AI upskilling, after CEO Greg Shove started exploring generative AI. Shove explained his reasoning this way: "I quickly realized that AI was a technological shift akin to the early internet, which at the time was a huge boon to my career." He told his team they would be infusing AI into every aspect of the business, from optimizing internal operations to reimagining the learning experience.